**Q: When Zapier talks about the Anthropic integration handling 10 times more tasks, that's Zapier's own staff using it more, correct?**

No, the case study ties that growth to Zapier's customers. Anthropic's Claude Enterprise case study says the Anthropic integration on Zapier processed 10 times more tasks than the year before, as users built workflows that draw on Claude's capabilities for their own businesses.

Internal use was measured with other figures in the same case study: 89% AI adoption across all Zapier employees and more than 800 AI agents deployed inside the company. The 10x figure is presented as the way Zapier's AI philosophy translated into increasingly valuable tools for its customers.